A startup founder wants his writing tool to include a long style guide and many sample articles in every request so the output matches his house voice. His worry is the bill and the wait, and he asks how much a reuse mechanism could realistically save.

Anthropic gave upper bounds when it announced prompt caching, which caches frequently used context between API calls. It said customers could provide Claude with more background knowledge and example outputs while reducing costs by up to 90% and latency by up to 85% for long prompts. Both figures are "up to" numbers and apply to long prompts. The announcement covered a public beta for Claude 3.5 Sonnet, Claude 3 Opus and Claude 3 Haiku. For the founder, the style guide and samples are the background knowledge and example outputs he would cache.